Connecting Claude Code to Amazon Bedrock involves setting up authentication, choosing a region, and pinning models, and an interactive wizard handles all three. First-time Bedrock users can open it from the login screen. Inside a session, it is the `/setup-bedrock` command. If the command menu doesn't list it, `CLAUDE_CODE_USE_BEDROCK=1` hasn't been set yet, and you run it by typing out the whole command name.